MCP Memory, the plugin by Mnemoverse that offers hosted persistent memory for AI agents, provides 12 tools. Its Claude marketplace listing names them in this order:

```
memory_write
memory_read
memory_list_recent
memory_feedback
memory_stats
memory_delete
memory_delete_domain
memory_create_room
memory_invite_to_room
memory_join_room
memory_list_rooms
vault_list
```

Eleven of the tool names begin with the prefix `memory_`, and `vault_list` is the only one that does not.